A logistics coordinator named Hana asked Claude in a Slack thread to work out why a shipment was late. Claude searched Slack, read another channel, and pulled data from a connected tool. She assumes the saved record is just the visible thread.

The record holds more. Claude Tag stores a session transcript on Anthropic's side, covering the work of one thread, channel, or direct message. It contains the messages Claude was shown and who sent them, files attached in the conversation, and earlier versions of messages that were later edited. It also contains what Claude retrieved while working: Slack search results, messages it read in channels it's in, and data from connected tools. Everything Claude said and did is included too.

Hana should count the retrieved shipment data and the other channel's messages as part of that transcript.